A recipe-planning service is moving from direct Messages API calls to Claude Managed Agents, where the model settings live on a saved agent. Its old requests chose the serving geography with `inference_geo` as a top-level request parameter. The developer copies that habit and writes the field beside `name` and `model` in the new agent definition.

That placement is wrong for Managed Agents. The Messages API takes `inference_geo` at the top level of the request, but in Managed Agents it is always nested inside the `model` object and is never top-level. The mistake is easy to make because the agent object is otherwise flat, with `model`, `system` and `tools` as top-level fields.

The corrected definition uses the object form of `model`:

```json
{
  "name": "Recipe planner",
  "model": {"id": "claude-opus-5-6", "inference_geo": "global"}
}
```

A per-session `model` override follows the same rule, with `inference_geo` inside the override's `model` object.